**Q: My hook matcher works for tool events, but I can't work out what it's comparing against. Is it always the tool name?**

Not always. In Claude Agent SDK hooks, a matcher is the filter that decides when your callbacks fire, and its `matcher` field is tested against a different value for each kind of event. For tool-based hooks such as `PreToolUse`, the value is the tool name, so `"Write|Edit"` selects Write and Edit calls. For `Notification` hooks, the value is the notification type instead, so a tool name is the wrong thing to put there.

The `matcher` field is a string whose default is `undefined`. SDK matchers obey the same rules as matchers in Claude Code settings files, including the exact-string and regular-expression evaluation paths and their version requirements.